An IT technician maintains a folder of PowerShell scripts and works on two machines: a Windows desktop with no Git Bash installed, and a MacBook. She wants Claude Code to run PowerShell commands directly on both.

Claude Code's PowerShell tool runs PowerShell commands natively, and whether it is on depends on the platform. On her Windows desktop, which lacks Git Bash, the tool is enabled automatically and she has nothing to do. On macOS, as on Linux and WSL, the tool is opt-in and needs PowerShell 7 or later. She installs `pwsh`, makes sure that it is on her `PATH`, and sets `CLAUDE_CODE_USE_POWERSHELL_TOOL=1`. The tool is in preview, and one known limitation is that PowerShell profiles are not loaded.